**Runbook: ending a per-session Python sandbox without losing memory edits**

*Scope:* Claude Managed Agents (beta), self-hosted environment, one container per session, memory stores attached, Python SDK, Linux or macOS.

**1. Confirm that the entrypoint cancels on a signal.** `EnvironmentWorker` installs no signal handlers, so the container must map SIGINT and SIGTERM to `task.cancel`:

```python
import asyncio, contextlib, signal
from anthropic import AsyncAnthropic
from anthropic.lib.environments import EnvironmentWorker


async def main() -> None:
    async with AsyncAnthropic() as client:
        task = asyncio.create_task(EnvironmentWorker(client, workdir="/workspace").handle_item())
        loop = asyncio.get_running_loop()
        for signum in (signal.SIGINT, signal.SIGTERM):
            loop.add_signal_handler(signum, task.cancel)
        with contextlib.suppress(asyncio.CancelledError):
            await task


asyncio.run(main())
```

`handle_item()` services one already-claimed work item. The client is opened with no credential because the worker uses the work secret, the per-session `secret` forwarded as `ANTHROPIC_WORK_SECRET`.

**2. Confirm that memory was active.** With memory support on, a work item that carries no `secret` for a session with stores fails; it does not continue without memory. With `memory_sync_interval=None` (`null` in TypeScript, a negative duration in Go), stores are neither downloaded nor synced, yet the system prompt still describes them to the agent. That value belongs only on workers whose sessions never attach stores.

**3. Send SIGTERM, not a kill.** The handler turns the signal into cancellation, and a cancelled worker still uploads changed memory files before the sandbox exits. A killed worker runs no teardown. Allow at least 30 seconds before any hard kill.

**4. Discard the container.** No host cleanup is needed. The image has to provide a writable `/mnt/memory`, but the memory directories need no bind mount to the host: the upload happens before exit, and a discarded sandbox leaves nothing behind.